**Are the artifact links in my Claude export a real backup? Can I open them anytime, from anywhere?**

Treat them as pointers rather than copies. Where a Claude data export lists artifacts as links (a change that is still rolling out), opening one requires signing in with an active Claude account that has access to that artifact. If the artifact is no longer available, the link won't open. For a copy you hold yourself, open the artifact in Claude and then export or download it, if that option is available for the artifact.